For an AWS team, the model it wants can decide where a browser or desktop agent runs. With the beta browser and computer use toolsets from the Python and TypeScript SDKs, an agent on Claude Mythos 5.1 or Claude Mythos 5 belongs on Amazon Bedrock, since the other AWS platform doesn't list them. An agent on Claude Sonnet 5.6, Claude Opus 5.6 or Claude Fable 5.2 cannot count on Bedrock, which lacks those three, and points instead to Claude Platform on AWS.